**Closing stages**

The closing stages of a measured latency search, which tests many speed changes to a Claude API workload on an eval, are three: choosing the two results, removing each kept change once, and the final re-run. They follow three of the four possible endings, namely a finished plan, a met target, and budget or time reduced to what was held back. The exception is a user who says stop. In that case no stage runs, no further spending occurs, and the report presents whatever had been established at that moment.